The percentile picked for a Claude API latency measurement needs enough tasks behind it, and splitting an eval shrinks both portions. If either portion would end up too small for that percentile, no split is made: the last confirmation reuses the tasks from the search in a fresh pass, and the report discloses the reuse. If both portions remain large enough, one can be reserved. A measured latency search decides this, together with its decision rules, as tasks set aside for the final re-run.